Missing `thinking` blocks are expected when a Claude API request has thinking configured and also requires a tool through `tool_choice`. A forced call skips thinking, and the response opens directly with the tool call. Such a request is accepted only in one mode, and not on every model; the exceptions appear in Anthropic's documentation under "Forcing tool use". Manual extended thinking (`type: "enabled"`) does not support forcing at all. The mode that does is adaptive thinking, requested with `thinking: {"type": "adaptive"}`.